**Describing each group as one input string**

Four groups are analyzed in the stakeholder example of the Claude Cookbook's "Basic workflows" notebook from December 19, 2024: Customers, Employees, Investors and Suppliers. Every group is written as a single multi-line Python string that opens with its name and lists three concerns as bullets. The first entry reads:

```python
"""Customers:
    - Price sensitive
    - Want better tech
    - Environmental concerns"""
```

Together the four strings form the list named `stakeholders`, which becomes the `inputs` argument of `parallel(prompt, inputs)`, the notebook's sample (non-production) helper that makes a concurrent LLM call per input.